Ordinary use of Anthropic's native applications, including Claude Code and the Claude apps for web, desktop and mobile, is what the usage included in a Claude subscription is designed for. Nobody other than the subscriber may use the plan. Subscribers authenticate with OAuth tokens or other methods, and these terms cover all six subscription plans: Free, Pro, Max, Ultra, Team and Enterprise.